**`disabledBuiltinTools` and other sessions' artifacts**

The `disabledBuiltinTools` setting in Claude Desktop on third-party (3P) affects more than the search of past sessions when it contains either of these names:

```json
[
  "mcp__session_info__list_sessions",
  "mcp__session_info__read_transcript"
]
```

While one of them is listed, Claude in a chat can't open the live artifacts, designs, and slide decks that other sessions made. The restriction covers chats only. In a task, Claude can still open those items.